**Q: Can someone show the whole loop, from options to final answer, for a Python agent with an MCP server?**

This is the Claude Cookbook pattern for the Claude Agent SDK, where `git_mcp` is the dictionary defining the Git MCP (Model Context Protocol) server:

```python
from claude_agent_sdk import ClaudeAgentOptions, ClaudeSDKClient

messages = []
async with ClaudeSDKClient(
    options=ClaudeAgentOptions(
        model="claude-opus-5-5",
        mcp_servers=git_mcp,
        allowed_tools=["mcp__git"],
        disallowed_tools=["Bash", "Agent", "WebSearch", "WebFetch"],
        permission_mode="acceptEdits",
        setting_sources=[],
    )
) as agent:
    await agent.query(
        "Explore this repo's git history and provide a brief summary of recent activity."
    )
    async for msg in agent.receive_response():
        messages.append(msg)

print(messages[-1].result)
```

Both classes come from `claude_agent_sdk`. You open the client with `async with`, send the prompt with `agent.query(...)`, and collect messages from `agent.receive_response()`. The final answer is the last message's `.result` attribute. "Agent" is the subagent tool, named "Task" before claude-agent-sdk 0.2.